**"End users" in Anthropic's ZDR eligibility rules: does that include our own staff?**

*New here. I keep seeing "end customers" and "end users" and can't tell who is meant, or why it matters whether they can prompt Claude.*

Your staff aren't included. End users are the people outside your company who use your product or service. "End customers" is a different term: those are the customers to whom you offer zero data retention (ZDR).

What end users can do with the model decides your next step. If they can't direct or prompt it, you classify each offering in your product. When your Anthropic account team confirms that you have only non-promptable offerings, you don't need the Platform Zero Data Retention terms for those offerings.